**Q: My TypeScript Agent SDK package is v0.3.301, so `addPlugins` should work, but the folder never shows up in `result.plugins`. I point `pathToClaudeCodeExecutable` at a `claude` binary I installed a while ago. Isn't the SDK version all that matters?**

The executable's version matters too. `addPlugins` needs both Agent SDK v0.3.301 or later and Claude Code v2.1.301 or later. A Claude Code executable older than v2.1.301 disregards the option: `reloadPlugins()` resolves after reloading only the plugins the session already had, which leaves your folder out of `result.plugins`.

Read `claude_code_version` on the init message to see which version is actually running. If it's below v2.1.301, run an executable at v2.1.301 or later. The SDK's bundled binary tracks the SDK's patch number, but a separately installed one can be older.